Marko Ng, a technical writer, had to fit a long list of tool names onto a one-page cheat sheet for his company's developers. He hoped for a rule that would let readers work out a name without scanning every line.

The tools shown on the Claude marketplace listing for Miggo, an MCP server for Miggo's public API, follow such a rule. Each name joins a resource type to a suffix. The six resource types are `services`, `endpoints`, `third_parties`, `findings`, `vulnerabilities` and `dependencies`. Every one has four tools, ending in `_search`, `_get`, `_count` and `_facets`. One full set looks like this:

```
findings_search
findings_get
findings_count
findings_facets
```

Swapping the prefix gives the other listed names, including `services_search`, `vulnerabilities_count` and `dependencies_facets`. Marko's sheet needs only the six types and the four endings.